A media planner at an agency uses DoubleVerify (DV) and wants to ask about how her campaigns are performing from inside Claude. She wonders whether she has to track down several separate add-ons, one for numbers and another for recommendations.

The Claude marketplace lists a plugin called DoubleVerify that addresses this. Its listing describes it as "the single plugin for all DoubleVerify agentic capabilities," so by that description one plugin covers them all. The listing names four things that it connects users to: DV campaign performance data, insights, recommendations and workflows. To get it, she opens the DoubleVerify page in the marketplace and chooses "Add to Claude." She should also note the label at the start of the description: the plugin is marked Beta.